Round 3 for a Claude-powered hiking-trail recommender has finished scoring, lower on test than round 2, and the developer is unsure whether a losing round needs any bookkeeping at all.

It does. In an eval hill-climb, the loop of changing a Claude app and rerunning a fixed eval, recording a scored round touches two files.

`_state.json`, the loop's state file, always gets the new round number. Its `best` entry changes only if this round's test score beats it, so here `best` stays where it was.

`narrative.md`, the running summary, gets two updates. The status table at the top gains the round's row and is kept current. The paragraph below it is rewritten wholesale to say which variant is currently winning and why, in terms of the changes. Only after every case has landed is the score reported, as a one-line headline in chat.